A startup founder has noticed that her best customers look alike: growing software companies of a certain size that run a particular set of tools. She wants to find more businesses of that kind before thinking about which individuals to contact.

That description is an ideal customer profile, the set of traits that mark a company as a good fit. The RocketReach connector for Claude finds companies that match such a profile by industry, headcount, revenue, funding, growth, location and tech stack, meaning the technologies a company uses. Her pattern translates into industry, headcount, growth and tech stack, and she could narrow it further by funding or location. The Claude marketplace listing says RocketReach searches 60M companies, and `company_search` is among the tools the connector provides.